**No model strings in our code, only SDK constants. Will the migrate command find them?**

*We reference Claude models through typed constants. I assume a tool like this only greps for quoted IDs.*

Typed constants are included. Model ID swaps in `/claude-api migrate`, from the `claude-api` skill, work across all supported languages (Python, TypeScript, C#, Go, Java, PHP, Ruby and cURL) and cover typed SDK constants. A move from Claude Opus 4.8 to Claude Opus 5.5 looks like this:

```text
Model.CLAUDE_OPUS_4_8 → Model.CLAUDE_OPUS_5_5
```

Before editing, the skill sorts each file into one of three classes: a caller, a model definer, or an opaque string reference. That classification comes ahead of any swap.